# Briefing: How `/analyze-fx-carry` Weighs Risk Against Carry

**Subject.** `/analyze-fx-carry` is a command in the partner-built LSEG Financial Analytics Plugin, kept in Anthropic's anthropics/financial-services GitHub repository. Its purpose is to evaluate FX carry trade opportunities for a currency pair. Alongside spot rates, forward points and the carry term structure, it brings in volatility risk and historical price context, drawing on LSEG's volatility surface and historical data tools. This briefing covers those last two components.

**Implied volatility.** For the volatility step, Claude is directed to call `fx_vol_surface` for the pair. Three measures are extracted from the surface:

- the at-the-money (ATM) vol at the target tenor, which is the forward horizon chosen for the analysis
- the 25-delta risk reversal
- the 25-delta butterfly

**The ratio.** Carry and volatility meet in one number. The command defines the carry-to-vol ratio as annualized carry divided by ATM implied volatility, so the same amount of carry yields a lower ratio when ATM vol is higher.

**Price history.** In the following step, Claude calls `tscc_historical_pricing_summaries` for the pair's RIC (its instrument code), passing these settings:

```
interval: "P1D"
tenor: "1Y"
```

With that one-year history, the command has Claude assess three things: the pair's 52-week range, where the current price stands within that range, and the direction of the trend. The history window is given as `"1Y"` in the command itself, separately from the target tenor at which ATM vol is read.